**Yardi Deal Manager in the Claude Marketplace**

Yardi Deal Manager is one of the plugins listed in the Claude marketplace. Its listing sums up the purpose in one line: "Surface commercial leasing pipeline insights from Yardi Deal Manager." The plugin does this by connecting a user's Yardi Deal Manager data to Claude, so that the user can work with that data conversationally, by asking questions in a chat.

Five subjects are named as open to questions: deals, tenants, properties, vacancies and CRM records. CRM stands for customer relationship management. According to the listing, users who ask about these subjects "get clear answers instantly." That statement about speed and clarity is the listing's own claim.

The intended audience comes from commercial leasing and property ownership. Four groups are named: leasing teams, brokers, asset managers and property owners. The listing describes them as people "who need timely, reliable insights to make confident decisions."

On the matter of control, the listing makes a single statement that covers every use of the plugin: "All interactions operate within the security and governance controls of your existing Yardi configuration." By that account, a question asked through Claude about a deal, a tenant or a vacancy falls under the controls that are already in place in the user's Yardi setup.